The platform group behind a restaurant-ordering assistant wrote its own AWS roles for the Amazon S3 bucket it registered with Anthropic. It now wants the bucket on a different KMS key. Simply swapping the default key after activation got the group's first attach refused.

For customer-owned storage in Enterprise Frontier Safeguards (beta, Claude Platform), IAM roles created with your own tooling can move to another key in this order:

1. Delete the External Storage, the bucket's registration with Anthropic.
2. Let every role except `media-erasure` use the new key, including where the `transcripts` and `review` roles' write conditions name the key.
3. In the new key's policy, let Amazon S3 call `kms:GenerateDataKey`.
4. Set the bucket's default encryption to the new key, named by its key ARN.
5. Register the bucket again and activate it.

Setups with fixed role names, such as `anthropic-efs-ingest`, need a new bucket instead.